Claude's Microsoft 365 connector uses delegated access, meaning Claude can read only what your own Microsoft 365 account can already read. When it can't find a document you know exists, confirm that you can open the document directly in Microsoft 365. Also make sure the file is stored in SharePoint or OneDrive, not only on your computer. SharePoint requires a work or school account, while OneDrive works with either account type.